**Claude availability in North America**

Claude, Anthropic's AI assistant, can be accessed in three North American countries: the United States, Canada and Mexico. Each has its own entry on the list of supported locations, meaning the places where access to Claude is offered. That list appears in the Claude Help Center article "Where can I access Claude?".